**One Request, One Container: Following an Agent Skill Through the Messages API**

Suppose a developer asks Claude, through the Claude API, to turn quarterly figures into a chart-filled spreadsheet with an Agent Skill, which is a package of instructions, metadata and optional scripts that Claude uses automatically when it is relevant.

**Naming the Skill.** In the Messages API, each Skill gets an entry in `container.skills` with two values, shown here as placeholders:

```json
{
  "container": {
    "skills": [
      { "type": "<skill type>", "skill_id": "<skill id>" }
    ]
  }
}
```

Managed Agents, the other API that supports Skills, is configured differently: Skills go in the agent's `skills` array, or they are loaded from a GitHub repository mounted on the session.

**Giving it a place to run.** The fragment above is incomplete as a request. Skills execute inside the container of the code execution tool, so that tool has to be included in the same Messages API request.

**Running.** Once the Skill starts work on the Claude API, three limits apply. It cannot reach the internet or call an external API. It cannot install packages mid-execution. It can rely only on dependencies that were configured in advance.

**Consequences for the spreadsheet.** The figures cannot be pulled by the Skill from an outside web service. Any charting library that its script imports has to be pre-installed, and the place to confirm this is the list of available packages in the code execution tool documentation. When a library is absent from that list, no install step can add it at run time, so the script has to be written around packages that are listed.